Create Deployment is an endpoint of the Managed Agents beta in the Claude API. It is called with `POST https://api.anthropic.com/v1/deployments` and creates a deployment, which names an agent and an environment for the sessions created from it. Anthropic's example call sends four headers: the JSON content type, the API version, the beta name and the API key as a bearer token. Below, `deployment.json` stands for a file holding the JSON body.

```bash
curl https://api.anthropic.com/v1/deployments \
    -H 'Content-Type: application/json' \
    -H 'anthropic-version: 2026-10-21' \
    -H 'anthropic-beta: managed-agents-2026-04-01' \
    -H "Authorization: Bearer $ANTHROPIC_API_KEY" \
    -d @deployment.json
```